To find out whether a Claude Enterprise organization is still on the older seat-based plan, look at the names of its seats. Seeing "Standard" and "Premium" seats confirms it: those labels belong to the seat-based model, which sets usage limits for each seat instead of billing all usage at API rates. The place to check is Organization settings > Members, available at claude.ai/admin-settings/members.